**Questions and answers: models, data and safeguards in Claude via AWS AI Factories**

*What is an AWS AI Factory in this context?*
It is a dedicated deployment that AWS builds and operates in a customer's own data center. Claude via AWS AI Factories is Anthropic's name for running Claude on it.

*How is Claude served, and where does inference happen?*
Amazon Bedrock serves Claude inside the AI Factory. All inference runs on AI infrastructure in the customer's data center, so prompts and outputs stay in the customer's own environment.

*Which model families can a customer build with?*
Claude Opus, Claude Sonnet, and Claude Haiku models are offered for building agents and applications.

*Are Claude Fable models included everywhere?*
Anthropic said that access to Claude Fable models will vary by geography.

*When do new Claude models arrive on premises?*
According to Anthropic, new models will be available in a customer's AI Factory when they launch in AWS Regions.

*Do those models use different APIs?*
Anthropic said they will come with the same Bedrock capabilities and APIs.

*Are Anthropic's safeguards offered in this deployment?*
Anthropic said that its Enterprise Frontier Safeguards will be available with Claude via AWS AI Factories. At the time of the announcement, Enterprise Frontier Safeguards was in public beta.